**Q: My QuickDesign connector is green in claude.ai, so I can spend my credits on images and videos from the browser now, can't I?**

Not yet. The quickdesign skill says that QuickDesign's paid-generation MCP tools, such as `quickdesign_image_generate`, `_video_generate` and `_ad_creator_generate`, belong to Phase 2 of the MCP rollout and are deferred until the OAuth path is stable. Until then, paid generation stays with the command-line tool, and anything that uses your credits is currently CLI-only. The skill also instructs Claude not to promise these tools to people using MCP on the web yet. A working connector gives you the Phase 1 offering, which consists of read-mostly tools.